**I assume that if I connect Claude to Movena, it can look at bookings but can't change or cancel them. Is that right?**

Yes. The Claude marketplace listing for the Movena plugin, which connects Claude to Movena for gym owners, staff and members, says the connection is "Read-only, and only with your approval in Movena." Read-only means Claude can answer questions from Movena's data, such as a staff member's question about bookings, without writing changes back. The listing also sets a second condition: the plugin works only when you have given your approval, and that approval is granted inside Movena itself.